# Pre-rollout checklist: turning off Allow local MCP servers for Claude Code

Work through this list before disabling **Allow local MCP servers** in the Enterprise Admin Console, the switch that stops local (stdio) MCP servers in Claude Code 2.1.335 or later.

- [ ] **Find hooks that call a local server.** If a hook checks tool calls through a server that gets stopped, the check is skipped. A hook with `onFailure` set to `block` then makes Claude Code refuse all matching calls; any other hook lets calls run unprompted where permission rules or the mode permit. Interactive terminal sessions open in Auto mode by default unless **Allow Auto mode** is off. List the server's command in the JSON to preserve the check.
- [ ] **Prepare the JSON on the Claude Code page.** This version permits one local server and all unblocked remote servers (drop `*` if computers have their own `allowedMcpServers` list, and copy theirs in):

```json
{
  "allowManagedMcpServersOnly": true,
  "allowedMcpServers": [
    { "serverCommand": ["node", "/opt/example/mcp-server.js"] },
    { "serverUrl": "*" }
  ]
}
```

- [ ] **Write plugin servers with full paths.** The plugin's folder is in the developer's home folder by default. Begin with `${HOME}` on macOS and Linux; on Windows, use forward slashes and `C:/Users/${USERNAME}` if the home folder has exactly that name. `${CLAUDE_PLUGIN_ROOT}` won't match. Plan to revise the entry at each plugin update, since the version is part of the path.
- [ ] **Account for 2.1.331 to 2.1.334.** These releases ignore the switch but obey the JSON, so the example above stops other local servers there. A list of only `serverUrl` entries stops the listed one too.
- [ ] **Verify.** A developer who has the server starts a new session and sees it in `/mcp`.